**VSDK_SkeletonDemo**

VSDK_SkeletonDemo is one of Zoom's official sample applications for the Video SDK on Windows, and the simplest of them. It contains the minimal code needed to join a session. According to the samples guide in the Zoom plugin for Claude, it demonstrates five things: SDK initialization, JWT authentication, joining and leaving a session, the Windows message loop, and a basic implementation of a delegate, the object an app registers with the SDK as a listener.